**Q: I'm new to trade studies. A colleague told me the weighted score isn't as objective as it looks. Is she right?**

She is, according to the trade-study-report skill in the Claude for Manufacturing plugin. A weighted total combines each option's scores with a weight for each criterion, and the skill says that this total looks objective but is arithmetic on numbers someone typed in. It describes one of those inputs, the weights, as "a judgment call dressed up as a fact." In its illustration, somebody in a room decided that cost was 30% and weight was 25%, while a different reasonable person in the same room might have said 28 and 27.